Grace is migrating a large test suite with Claude Code and keeps returning to her desk to find it paused on yet another approval prompt. She wants fewer interruptions but doesn't want to remove every safeguard.

Auto mode, a Claude Code permission mode, is aimed at this. Claude works without routine permission prompts while a classifier, an automated check running in the background, examines most actions. The classifier is targeted at blocking actions that are irreversible, destructive, or aimed outside her environment. When it blocks something, Claude usually finds a safer approach or asks Grace for the go-ahead, so she may still see an occasional question. The classifier checks most actions, not all of them. She can configure permissions in her settings file.